To stress-test a point-of-sale system, a QA engineer has a model write huge files of fake transactions, about 250,000 tokens each. She wants each file in one response and plans to use Claude Sonnet 5.6.

The Message Batches API has a beta feature for long responses. This beta header allows up to 300k output tokens:

```text
output-300k-2026-03-24
```

It applies to these models: Claude Opus 5.5, Claude Opus 5, Claude Sonnet 5.5, Claude Sonnet 5, Claude Haiku 5.5, Claude Opus 4.8, Claude Opus 4.7, Claude Opus 4.6, and Claude Sonnet 4.6.

Claude Sonnet 5.6 is not among them, and its listed max output is 128K tokens on the synchronous Messages API. She can send batch requests with the header to a supported model such as Claude Sonnet 5.5, or keep Claude Sonnet 5.6 and generate each file in parts.